Separating inputs, calculations and outputs is one of five standards for how a financial model is built in the Financial Modeling Suite for Claude. The other four are version control and change tracking, error checking and validation, clear assumption documentation, and consistency in formatting and structure. They appear under the heading "Modeling Standards" in the `SKILL.md` file of the `creating-financial-models` skill in Anthropic's claude-cookbooks repository.